**Cautions on `remoteFileDownloads` values**

`remoteFileDownloads` decides which files Claude Desktop on 3P users can download from an SSH host or WSL in Code, and two of its values come with warnings. The value `all` can let files be taken off a host in bulk on devices that block `ssh`, and the app keeps no log of it. The value `none` is not a security boundary, because users can still open files.